**Where to begin prospecting**

The founder of a small industrial design studio has a few hours a week for finding clients. She wonders whether to work through a long directory of businesses that have never heard of her, or to begin somewhere warmer.

Leadfeeder's listing in the Claude marketplace argues for the second route. Its pitch for the Claude connector reads: "Start from the demand your website already creates, not a cold database." The reasoning follows from what Leadfeeder says it does, which is to show the companies visiting a site and how well they fit the owner's ideal customer. A company that has visited is already showing interest. In practice, the founder connects Leadfeeder to Claude and asks in plain language for the right-fit companies showing interest this week, then for what they viewed.